A logistics team lead has been sending his staff scattered tips about AI whenever he comes across them, and the result is patchy. Some people know a trick or two, while nobody can explain what the assistant actually is or how to work with it well.

Claude 101 fits this gap. It is a course on Claude Academy, presented by the education team at Anthropic, the company that makes the AI assistant Claude. The course teaches what Claude is, what it can do and how to collaborate with it effectively. That covers working directly in Claude as well as working with Claude in the tools a person already uses. The team lead can send his staff to Claude 101 on Claude Academy, where the course begins with a lesson called Orientation.